**Q: I'm reading through the knowledge-wiki quickstart in anthropics/claude-quickstarts and want to see what the agents are told. I assumed the prompts were all in `utilities.py` along with the helper code. Is that where I should look?**

No, the prompts have their own directory. In `managed-agents/knowledge-wiki`, `prompts/` holds three kinds of prompt: the consolidation agents' prompts, the lead agent's prompt and the baseline analyst's prompt. The file `utilities.py` has a different job, which is to hold the functions that the notebook `distill_documents_into_knowledge_wiki.ipynb` uses. To read the agents' instructions, open `prompts/`; to read the notebook's functions, open `utilities.py`.